# Comparison: Two Ways to Build the Research Desk

The Research Desk lives in `research-desk/` within anthropics/cwc-workshops, the GitHub repository of materials from Anthropic-run Code with Claude workshops. It teaches Claude Managed Agents by having participants build an equity research desk that reads SEC filings with `edgartools` behind a self-hosted web console. As workshop sample code, it is neither maintained nor open to contributions.

The workshop is build-it-yourself. On the `main` branch, five parts are left as numbered `TODO(workshop-N)` stubs: the chat round-trip (sending a message and streaming the reply), the agent definitions, the memory mount, the outcome kickoff and the dispatch handler. A participant has two kinds of help for filling them in.

| | Written walkthrough | Claude Code coach |
|---|---|---|
| Where it is | `WORKSHOP.md` | The bundled `/workshop` skill |
| How to begin | Read the acts, the stages of the walkthrough | Open the directory in Claude Code and type `/workshop act 1` |
| How to continue | Follow the acts through the stubs | Type `/workshop next` |
| What it offers | The full guided walkthrough | Makes or guides each change, explaining as it goes |

Finished versions of the stubbed files are kept in `solutions/`.

On either route the app is the same Next.js and TypeScript project. Python appears in just one place, the `edgartools` library, which runs inside the agents' sandbox.